**How to add the Claude Academy connector**

The Claude Academy connector lets Claude search and read Anthropic's learning site. It is a Model Context Protocol (MCP) server, and the setup depends on where you use Claude.

**Claude on the web or desktop**

1. Open Customize → Connectors and choose Discover.
2. Find Claude Academy and click Connect. There is nothing to sign in to, so it is ready immediately.
3. Inside a chat, open the tools menu and confirm that Claude Academy is enabled.

On Team and Enterprise plans, an organization owner or admin may need to enable the connector for the organization before these steps work.

**When the directory doesn't list it yet**

Add a custom connector instead. Name it "Claude Academy" and give it the URL https://academy.claude.com/mcp.

**Claude Cowork**

No separate setup is needed. Cowork uses the same connectors as Claude on the web and desktop, so one connection under Customize → Connectors makes Claude Academy available in Cowork sessions.

**Claude Code**

Register the server with this command:

```
claude mcp add --transport http claude-academy https://academy.claude.com/mcp
```

Afterward, run `/mcp` inside Claude Code, which shows the server as connected.

**Any other MCP client**

The server is a standard Streamable HTTP server. Open https://academy.claude.com/mcp in a browser, and it returns a JSON configuration snippet that is ready to paste.

To try the connection, ask something like "List every Academy tutorial for Claude Cowork."